**Q: How do I get back something I typed earlier in Claude Code without retyping it? And what are those actions called if I want different keys?**

Claude Code has three actions for navigating command history:

| Action | Default key | Effect |
| :- | :- | :- |
| `history:search` | Ctrl+R | Opens history search |
| `history:previous` | Up | Goes to the previous history item |
| `history:next` | Down | Goes to the next history item |

Up and Down step through items one at a time, while Ctrl+R opens a search of the history. Those `history:` names are what you map keystrokes to in `~/.claude/keybindings.json`, the file that the `/keybindings` command creates or opens.